**A policy file to put in front of the board**

Directors reviewing an AI policy get an executive summary, detailed provisions and appendices of forms and templates in Claude Academy's nonprofit example. Six sections make up the body: Governance Framework, Data Privacy & Protection, Appropriate Use Cases, Staff Guidelines, Ethical Standards and Implementation Plans. A lawyer should still examine the text before the board votes to adopt it. Claude delivers all of this as a Word document styled for board presentation.